**Automatic caching**

Automatic caching is the simplest way to start with prompt caching on the Claude API, the feature that stores already-seen content so later calls don't reprocess it. Add a single top-level `cache_control` to the request, and the cache breakpoint, the marker for how much of the prompt to cache, is placed for you. On a later turn, `usage.cache_read_input_tokens` shows whether the cache was read.